**I'm building a landing page and wondering how the frontend-design skill handles animation. Does it want little effects sprinkled everywhere?**

It prefers fewer, high-impact moments. The frontend-design skill, an example in Anthropic's November 19, 2025 article on creating Skills, holds that a single well-orchestrated page load with staggered reveals, done with `animation-delay`, creates more delight than scattered micro-interactions. It still has Claude use animation for effects and micro-interactions, including scroll-triggering and hover states that surprise. On tooling, Claude should prioritize CSS-only solutions when the output is HTML and use the Motion library for React when it is available.